The `policy-drafting` skill of the employment-legal plugin, in Anthropic's anthropics/claude-for-legal repository, singles out California on two topics in its table of rules that vary by jurisdiction. On meal and rest breaks, the skill calls California the outlier, citing penalty pay, and describes most states' rules as minimal. On expense reimbursement, it says that California requires reimbursement and most states don't.